**Freeing a leftover volume by hand**

When a deleted session's `/workspace` volume lingers in a Kubernetes install of self-hosted Claude Managed Agents, verification comes before removal. Forward the server's port, set `ANTHROPIC_API_KEY`, and ask the server for the session using the `ant` CLI:

```bash
ant --base-url http://127.0.0.1:8400 beta:sessions retrieve --session-id <session-id>
```

Session details in the output mean it still exists and must be left alone. The answer that permits cleanup is `404 Not Found` with `Session not found`. Then delete the owning object, which erases the files except under a `Retain` reclaim policy. That object is `sandboxclaims` on non-GKE clusters and `sandboxes` on GKE:

```bash
kubectl -n cma delete sandboxes -l anthropic.com/session-id=<session-id>
```